**The dual isolation model in Anthropic Sandbox Runtime**

Anthropic Sandbox Runtime (`srt`) rests on the position that effective sandboxing needs filesystem isolation and network isolation together. If files are left unisolated, a compromised process could exfiltrate SSH keys or other sensitive files. If the network is left unisolated, a process could escape the sandbox and gain unrestricted network access. The runtime therefore sets rules for reading, writing and connecting, and the three do not share one pattern.

Reading follows a *deny-then-allow* pattern. A process may read everywhere by default. The user can deny a broad region such as `/Users` and then re-allow a particular path inside it, such as `.`, because `allowRead` takes precedence over `denyRead`. One exception applies: a `denyRead` entry that is more specific than the `allowRead` region containing it remains denied. With `allowRead: ["."]`, entries such as `denyRead: ["**/.env"]` or `["./secrets"]` still block reads.

Writing follows an *allow-only* pattern. Nothing is writable by default, paths such as `.` or `/tmp` must be allowed explicitly, and an empty allow list means no write access. The precedence is the reverse of reading, since `denyWrite` overrides `allowWrite`.

Network access is also allow-only. All of it is denied until domains are listed, and an empty `allowedDomains` list leaves the process with no network access. Traffic passes through proxy servers running on the host. An HTTP proxy handles HTTP/HTTPS, a SOCKS5 proxy handles other TCP traffic, and these proxies enforce the domain allowlists and denylists.